A controller at an architecture firm, Hannah, closes the books once a month and only cares about monthly caps on her colleagues' Anthropic spending. The engineer who builds her report keeps sending several rows per person.

Those extra rows come from how `anthropic_effective_spend_limits`, a data source in the public-beta Anthropic Terraform provider, behaves by default. When the optional `period` argument is omitted, it returns one row per period for which each member resolves a spend limit. Setting `period` restricts the report to the limit periods listed:

```hcl
data "anthropic_effective_spend_limits" "monthly" {
  period = ["monthly"]
}
```

The engineer should avoid passing `period = []` as a way of saying "no filter." An empty list matches nothing. To get every period back, the argument has to be left out.